**Q: How do I see all my matters in the ip-legal plugin, and which one I'm currently in?**

Run the `list` subcommand of the matter-workspace skill in the ip-legal plugin, part of Anthropic's claude-for-legal repository:

```
/ip-legal:matter-workspace list
```

A matter workspace is a folder that holds one client's or engagement's context. The command enumerates `matters/*/matter.md` under `~/.claude/plugins/config/claude-for-legal/ip-legal/` and reads each file's front-matter or first few lines to find the matter's status. It then prints a table with six columns: Slug, Client, Matter type, Status, Opened and Active. An asterisk (`*`) marks the currently active matter. If any closed matters exist in `_archived/*`, they are shown under a separate "Archived" heading.